Some applications were never built for automation, yet a person sitting at a keyboard can still operate them by looking at the screen. An agent can take the same approach: it is given a screenshot and responds by clicking, typing, and scrolling as a human operator would. On the Claude Platform, Anthropic calls this capability computer use, and developers rely on it to build agents that operate software they can see.